Screenshots pile up fast in a website-testing agent on Claude Fable 5.1. Its capture tool returns only a filename, and the harness then posts the picture in an ordinary user turn. Even after downscaling at ingestion, which is the first choice, the history grows too large.

The second choice on the Claude API is to return each generated or fetched image inside the `tool_result` of the tool that produced it. Server-side context editing can clear old tool results, images included, without a client edit. There is no server-side way to prune an image that sits in a plain user turn.

This matters because Fable 5.1 has preserved thinking, which checks every `thinking` block against the conversation as the client sent it. Deleting a screenshot on the client invalidates later thinking, while server-side tool-result clearing does not count as an edit.